**Using browser chats as a notebook**

Jamal, a graduate student, drafts his thesis in Word on the web and treats old Claude conversations as research notes. One week, several of them are no longer listed, although he deleted nothing himself.

In Office on the web, the Claude for M365 add-in runs in a cross-origin frame, which means it is embedded from a different address than the Office page. Browsers therefore classify its storage as third-party. Tracking prevention, policies that block third-party cookies, and similar controls partition that storage or evict it, and browsers evict third-party storage on their own schedule.

Chat history in Office on the web should be regarded as temporary. Anthropic does not back up this data, and chat history does not sync between devices or browsers, so Jamal should not rely on the conversation list to hold his notes.